By default, the developer pays for a Claude API request sent for a linked customer under Linked billing (beta). Writing `self` as the payer gives the same result as saying nothing about payment. To shift one request's cost onto the customer's Claude organization, the body carries this:

```json
"billing_policy": { "bill_to": "user_profile" }
```

The developer-pays options are unavailable when Anthropic has limited the developer's organization to billing customers. The choice is made request by request, and the body field that holds it is `billing_policy`.